**`BetaStorageMember` and `BetaStorageMemberParam`**

`BetaStorageMember` is a union type in the Claude platform's beta Workspaces API, meaning that a value is one of several listed types. Its three variants are `BetaInternalStorage`, `BetaExternalStorageMember` and `BetaNoStorage`. The related union `BetaStorageMemberParam` also has three variants, each carrying the same name with `Param` appended.

```
BetaStorageMember = BetaInternalStorage or BetaExternalStorageMember or BetaNoStorage
BetaStorageMemberParam = BetaInternalStorageParam or BetaExternalStorageMemberParam or BetaNoStorageParam
```